The two Azure commands in the Verification Portal's setup go to different roles. Give the first to a person with a Microsoft Entra role such as Cloud Application Administrator. The second is run by an owner of the subscription. When you hand the commands over, include the directory (tenant) ID. Together they grant Anthropic verification access for linking the Azure subscription.